**Managed Agents deployments and environment variable credentials in `ant`**

*Question:* Two `ant` versions came out on June 9, 2026, and I can never remember which did what. Which one has Managed Agents deployments?

*Answer:* That is 1.12.0. Anthropic's `ant` CLI (anthropics/anthropic-cli) published both 1.11.0 and 1.12.0 on 2026-06-09. Version 1.12.0 added API support for Managed Agents deployments and for environment variable credentials. Version 1.11.0 was the release for the claude-mythos-5 and claude-fable-5 models and for fallbacks on refusal. Because the two share a date, go by the version number: deployments and environment variable credentials arrived with 1.12.0, so 1.11.0 is too early for them.